Setup links in Claude Tag let a teammate submit a service's credential for a connector, which is the credential Claude holds to act in a tool from Slack. They have two limits. They work only for the Bearer and Basic credential types, and they can't carry path prefixes. With any other credential type, or with a credential that has path prefixes, the **Copy setup link for another admin** button is unavailable. An admin who wants the submitted credential limited to specific paths approves it first and then restricts it by path.